A mobile developer has finished a file of instructions describing how his team writes release notes, and he does not know where to put it so that Claude Code will pick it up. Anthropic's November 19, 2025 guide to creating Skills gives the location. A skill is a set of custom instructions in a SKILL.md file. For Claude Code, the developer creates a `skills/` directory in the plugin or project root and adds skill folders, each containing a SKILL.md file. The guide's example structure is:

```
my-project/
├── skills/
│   └── my-skill/
│       └── SKILL.md
```

His release-notes instructions would go in their own folder where `my-skill` appears. The guide says Claude discovers and uses the skills automatically when the plugin is installed.